**Q: I'm new to Claude Code, and it just stopped to ask me about a command that had my email address in it. Did I break something?**

Nothing is broken if the address was the one on your account and the command was about to send it out. Claude Code 2.1.317, released November 3, 2026, added a check that asks before a web or shell tool call sends your account email address to the network. A tool call is an action Claude takes for you, such as making a web request or running a shell command. The check was described for those two kinds of call, web and shell, and for the email address of your account. Read the call and decide whether the address should go out.